Metric-relative ties are a hazard when comparing Claude prompt variants on an eval. A tie is a statement about one particular metric, and another metric may still separate the variants. In a measured ablation that ran a cleaned opener with and without a forced-reasoning ritual, the held quality gate tied exactly. The partial-credit diagnostic from the same comparison moved. A report of that result is accurate only if it says which metric tied.